Resources and prompts in the Model Context Protocol (MCP) each get two lessons in Claude Academy's course "Introduction to Model Context Protocol". Resources appear in "Defining resources" and "Accessing resources", and prompts appear in "Defining prompts" and "Prompts in the client". These four lessons follow "Implementing a client", and all five are listed under the part titled "Connecting with MCP clients".